**What triggers `conflict_error`**

`conflict_error` is returned, with HTTP status 409, when a request to Claude Managed Agents (beta) clashes with the current state of the resource it targets. Updating an agent while sending a stale `version` is one such clash. Client code should recognize the situation by testing for status 409. The `message` string in the error body is unsuitable for that test, because its text can change.